**Q: The list of fields a resuming request can change includes `thread`. Does that mean my app on Claude Models on Google Cloud (Google managed) can use message threads?**

It doesn't. That list describes Resumable Messages in general, and `thread` does appear in it alongside `max_tokens`, `stream`, `server_timeout_minutes`, and `service_tier`. Platform availability is a separate matter: Claude Models on Google Cloud (Google managed) doesn't offer message threads at all. Enabling the Resumable Messages beta (header `resumption-2026-10-08`) doesn't add them, and leaving it off doesn't either.

You can still use Resumable Messages there in beta, without threads. Amazon Bedrock (`bedrock-mantle` and `bedrock-runtime`) has the same gap, so moving to it wouldn't give you message threads.